**Default values on prompt parameters**

A default value on a parameter of an MCP Python SDK prompt function makes the matching argument optional, so people running the prompt can leave it out. A parameter without a default is required. In the example below, a meeting date has no sensible default, so `day` is given none, and the person running this prompt (a saved message on an MCP server) must supply a date:

```python
@mcp.prompt()
def book_team_meeting(day: str) -> str:
```